To learn whether the action-refusing hooks of a Claude Code mod (a plugin whose code registers event handlers) have a `.catch` handler, run `claude plugin validate --json` on v2.1.290 or later and read `gatingHooks` under `contents`. A `tool.call` hook is one such hook, and items report `module`, `pattern`, `hook` and `hasCatch`. From v2.1.326, two more fields under `contents` describe hooks modules. Per-module details like `hooks` and `uses` are in `modules`, which is `null` if the code that loads is unknown, and the WebAssembly compiled by each module is in `wasm`.